Since Claude's multi-edit tool no longer exists, edits are made as individual Edit tool calls. For Cowork sessions under Chat and Cowork unified, which brings Cowork's features into claude.ai chat, those calls show up in `file_edit_count` and `edit_tool_count` within `chat_cowork_unified_metrics.sessions`. Claude Enterprise organizations reading List User Activity with a `read:analytics` API key still see the neighboring field `multi_edit_tool_count`, and should expect either null or 0 from it.